The cost dashboard for an online chemistry course's study helper records only input and output token counts. Its developer recently added `cache_control`, the prompt-caching marker, to the long syllabus in each Claude Messages API request, and those two numbers don't tell her whether the syllabus is being reused.

The response already carries the evidence. Inside its `usage` object, `cache_creation_input_tokens` and `cache_read_input_tokens` are the two fields for verifying cache hits. With the cURL output saved in a shell variable named `response`, she extracts both:

```bash
echo "$response" | jq -r '.usage.cache_creation_input_tokens'
echo "$response" | jq -r '.usage.cache_read_input_tokens'
```

`jq` is the right parser here. `grep` and `sed` should be avoided, since regex parsing breaks on the quotes, escapes or multi-line content that JSON strings can hold.